# How to run a first contract review in Claude Cowork

These steps produce a clause table and a redlined draft for an incoming master services agreement (MSA), using the Claude desktop app.

1. **Collect the files.** Place the counterparty's MSA and your contract playbook, which holds your team's standard positions, in a single folder on your machine. An example is `Contracts / Acme-MSA` containing `Acme-MSA-v3-counterparty.docx` and `contract-playbook-2026.pdf`.

2. **Select the folder.** In the Claude desktop app, click **+ Add folder** and choose it. This becomes the working folder. Claude reads from it and writes the clause table and the redlined draft back into it, beside the original.

3. **Save it as a project.** A project keeps the playbook, your instructions and memory attached, which spares you from uploading them again when the next contract arrives.

4. **Add the Commercial Legal plugin if you can.** Its /review skill is already structured to check a vendor agreement, NDA or SaaS subscription against a playbook, flag where it deviates and draft redlines. If your admin manages plugins and this one isn't available yet, skip the step, because the prompt in step 5 works without it.

5. **Send the prompt.**

```
Review this MSA clause by clause against our contract playbook. For each clause, mark it green, yellow, or red against our standard, explain why in one or two sentences, and where it's yellow or red draft the redline and the rationale for opposing counsel.
```

6. **Open the working folder** to read the clause table and the redlined draft.